**Why does Claude Slides list PowerPoint twice in the Download menu? I'm new to this and don't know which one to click.**

The two entries differ in how they treat fonts. "PowerPoint, current fonts" goes with the fonts your Claude Slides deck already uses. "PowerPoint, basic fonts" replaces your fonts with ones every computer has.

So the decision comes down to the machine that will open the file. If you aren't sure it has your deck's fonts, the basic fonts version removes that question, at the cost of swapping out your typefaces. If keeping the deck's own fonts matters more, such as a brand typeface, pick the current fonts version.